A support team lead noticed that his team's help article bot, which runs on the Claude API, receives fragments that start halfway through a word. His workaround has been to pad articles by hand so the cuts land in harmless places, and every edit to an article undoes the padding.

The bot uses size-based chunking, which splits text into equal-length strings for a RAG (Retrieval Augmented Generation) pipeline. The fix is overlap between chunks. With overlap, each chunk includes some characters from its neighboring chunks, which gives better context and helps preserve complete words and sentences. In practice the splitting code starts each new chunk a little before the previous one ended, for example 20 characters back on a 150-character chunk. Text near a boundary then appears in both chunks, and the articles no longer need manual padding.